**A mapping bug sent the wrong user profile IDs with our Claude traffic for days, and nothing errored. How did those calls go through?**

That outcome is possible on Amazon Bedrock and on Claude Models on Google Cloud (Google managed). A user profile ID attributes a request to one of your end customers, and on these two platforms an ID that matches none of your user profiles can still come back with a successful response. A malformed ID is different: Google managed rejects it with a `400`, and Bedrock does too on requests that can carry an ID. Success, then, is no proof that the ID is yours. Repair the mapping so that it emits only IDs of profiles you created, and send them only from AWS accounts and Google Cloud projects you linked.